**Questions and answers: hosting, meetings and webinars in the Zoom Meeting SDK for Web**

The answers come from the error-code reference in the Zoom plugin, the Claude plugin for Zoom integrations in Anthropic's knowledge-work-plugins repository.

**Why does starting a meeting or webinar fail for someone who is not the host?** `3003` ERROR_NOT_HOST means the user is not the meeting host, and the fix is to start with the host's ZAK token (passed in the `zak` join parameter). For webinars, `3624` HOST_EMAIL_REQUIRED means the host or alternative host is needed, so host credentials are used to start.

**What if the host account is the problem?** An inactive host produces `3625` HOST_INACTIVE, and the host has to activate the account. Both `3702` and `3709` are named HOST_NOT_FOUND and call for verifying the host account.

**How do `3711` and `3005` differ?** `3711` CANT_HOST_CONCURRENT concerns hosting multiple meetings, and the other meeting must be ended first. `3005` ANOTHER_MEETING_RUNNING concerns already being in another meeting, which must be left first.

**Which codes describe a missing or unstarted meeting?** `3001` ERROR_NOT_EXIST, with the alternate `3610`, means the meeting number should be verified. `3008` MEETING_NOT_START means waiting for the host or using "join before host".

**What can an attendee be required to supply?** A webinar that returns `3000` EMAIL_REQUIRED needs `userEmail` in the join params. `3099` REGISTRATION_REQUIRED is answered with the `tk` token from the registration API, and `3100` LOGIN_REQUIRED with a ZAK token for an authenticated join.

**Can a removed user come back?** The reference says a user who gets `3009` BE_REMOVED cannot rejoin and should contact the host.